**Q: What actually happens if my code edits history and fails the Claude API's preserved-thinking check? Can I make it carry on regardless?**

The check ties each thinking block to the conversation that produced it. Where it is enforced, a request with an invalid edit is rejected by default.

You can opt into dropping the failing thinking blocks instead. That option needs a request field and a beta header, and the same header is required to get the response's list of dropped blocks. Dropped blocks are not billed, but the session can still cost more, since the model may think again to rebuild them.

Checked models and failure behavior change with releases. The field, header and current rules are at `https://platform.claude.com/docs/en/build-with-claude/preserved-thinking/prefix-checks.md`.